An automated style checker at a freight-brokerage firm flags a downloaded Terraform file. It suggests renaming labels to the house scheme, trimming custom roles and dropping a `prevent_destroy` line. A teammate adds that recreating a grant often clears odd behavior.

The file is `customer-bucket-setup-gcs.tf`, which builds the Google Cloud bucket for customer-owned storage in Enterprise Frontier Safeguards (beta), where Sealed Safety Data stays in your own cloud account. Each of those suggestions risks losing data or cutting off Anthropic's access to the bucket, so decline them all:

- Don't change or remove the file's rules, roles, grants or labels.
- Leave `prevent_destroy` in the file.
- Never run `terraform taint` on a grant.
- Never run `terraform apply -replace=...` on a grant.